The `name` field links the two steps of serving a custom tool from a self-hosted sandbox in Claude Managed Agents (beta). A custom tool is one your own code runs. First, add a `custom` entry to the agent's `tools` to declare it. Second, register the implementation with the worker. The `name` in the declaration has to match the tool the worker registers: an entry named `get_order_status` needs a registered tool called `get_order_status`.